The Binder Gauntlet back-test included known PD-L1 binders in several formats. One was the single-domain antibody KN035 (PDB 5JDS), which is the PD-L1-binding domain of envafolimab. Four were antibody variable regions (Fv), of atezolizumab, durvalumab, avelumab and BMS-936559, taken from their PD-L1 co-crystal entries PDB 5X8L, 5X8M, 5GRJ and 5GGT respectively. The last two were de novo binders, DBL1_03 (PDB 7XYQ) and DBL2_02 (PDB 7XAD), published by Gainza et al. in Nature in 2023.